A tool that drafts hotel managers' replies to guest reviews got faster after a system prompt edit. Its builder ran one batch of reviews through Claude Opus 5.6 with the edit and without it, charted the response times, and declared success.

Speed is one of four things to compare when testing a change to adaptive thinking, the mode in which Claude chooses per request whether to reason and for how long. A with-and-without run should cover:

* **How often Claude thinks:** some responses have a thinking block and some have none.
* **Output tokens:** `output_tokens` in the Messages API response's usage.
* **Latency:** the figure already charted.
* **Answer quality:** whether the drafts still address a tangled complaint properly.

The last item matters here, because asking for less thinking can lower quality on tasks that need it. The `thinking_tokens` count, under `usage.output_tokens_details`, shows how much Claude thought on each request.